Worried that authors might swap files after approval, a developer at a theme-park operator downloads every flagged Claude plugin nightly and compares checksums. The checksums have never differed.

They won't: in the Plugins API for Claude Enterprise organizations, a version's files never change. New content arrives as a new version with its own `pluginver_` ID. A review job can therefore store each reviewed version's ID together with its `content_scan`, the scan result, and skip that version later unless `content_scan` has changed since the review. When it has, fetch the archive again using an Enterprise Admin API key with `read:plugins`:

```
GET /v1/organizations/plugins/{plugin_id}/versions/{version}/content
```

Compare `content_scan` directly, because a change to it alone does not move `updated_at`. One exception applies: if every scanned plugin in a response reads `scan_unavailable`, results might be unavailable, and that does not count as a change.